Keeping traffic flowing while a history-editing bug gets fixed is possible on Claude Fable 5.2 and Claude Mythos 5.2. In place of the prefix check's 400 error, which follows a change to content before a thinking block, the Claude API can discard the affected thinking blocks and carry on. There is a cost to weigh: output tokens can rise when blocks are dropped, so the underlying edit still needs a fix. To opt in, send the `thinking-binding-controls-2026-08-01` beta header and set `thinking.block_binding.prefix_mismatch_behavior` to `"drop_block"`.